Two stage managers at a theater each began a Claude session in September 2026 outside any project and filed it later. One's early usage appears under a project, while the other's doesn't. In Claude Platform's usage and cost reports (beta, header `analytics-usage-cost-2026-08-24`), unassigned usage from before December 15, 2026 (UTC) can be listed under the project that its session had when the data was last calculated. That happens only if the project's ID starts with `claude_proj_`. The second manager's session was in an upgraded project with a `chan_` ID, so the usage is in the rows with no project.

A recalculation of a past month can move such usage. After a move, its tag value is the one that the new project had when the usage occurred, which may differ from the project's `production` tag today.